**Q: Clear Street plugin: which tools cover my account?**

Six of the tools on the Clear Street plugin's Claude marketplace listing have names that refer to accounts, orders or the portfolio:

- `list_accounts`
- `get_account_balances`
- `get_account_positions`
- `get_orders`
- `get_order_by_id`
- `get_portfolio_history`

These names match the account information that the listing says Clear Street MCP can access, including balances, positions, orders and portfolio history. Orders appear twice, under `get_orders` and `get_order_by_id`. The listing gives the tool names only and does not describe their parameters.